**Self-test: sending, retrying and streaming in the Anthropic Go SDK**

**1. A non-streaming Messages call in Go returns `streaming is required for operations that may take longer than 10 minutes`. Did the Claude API receive the request?**

No. The message comes from the SDK, which derives a duration estimate from `MaxTokens` and declines to send a non-streaming request estimated at more than 10 minutes.

**2. Which change clears that error: a longer context timeout, `option.WithRequestTimeout()`, or `client.Messages.NewStreaming()`?**

The second and third both work, and streaming is the recommended choice. The request timeout has to be non-zero, has to be passed directly to the client or the request, and should be long enough for the response to finish. An idle connection can still drop under this approach. Putting a timeout on the context leaves the error in place.

**3. A stream begins normally and then delivers nothing for six minutes. What happens under default settings?**

It has already failed at the five-minute mark, because a started stream is allowed 5 minutes with no data. `option.WithStreamIdleTimeout()` adjusts the allowance on either the client or the request, and passing `0` turns it off.

**4. `client.Beta.Agents.New()` receives 429 Too Many Requests. Does the SDK retry it?**

Yes. A 429 is one of just two cases in which this kind of create method is retried. The other is a failure to connect, where the request was never sent.

**5. Why are those two cases safe for a create method?**

The API has not processed the request in either one, so a second try cannot leave two copies of the resource.